# Code review: an MCP Inspector baseline check in CI

A pull request replaces a fixed latency threshold with a baseline comparison in the MCP Inspector CLI:

```bash
# release job
mcp-inspector --cli <server> --method tools/call --tool-name search \
  --tool-arg query=mcp --load --load-duration 30 --format json > baseline.json

# per-change job
mcp-inspector --cli <server> --method tools/call --tool-name search \
  --tool-arg query=mcp --load --load-duration 10 \
  --load-baseline baseline.json
```

**Approach: approved.** An absolute threshold needs picking and then re-picking as the server evolves. Saving one run's summary and comparing later runs with it gates on "no worse than last time" instead.

**Blocking: the durations differ.** The baseline ran for 30 seconds and the check runs for 10. Both runs must share a shape, which covers the tool or scenario steps, concurrency, duration, request count, rate, open loop, connections, churn and stages. As written, the job exits `1` with `load_baseline_mismatch` and lists the differences. If steps are added later, the comparison goes stage by stage.

**Blocking: no regression budget.** The job needs `--load-max-regression` to fail on a regression. The corrected command fails when anything is more than 10% worse:

```bash
mcp-inspector --cli <server> --method tools/call --tool-name search \
  --tool-arg query=mcp --load --load-duration 30 \
  --load-baseline baseline.json --load-max-regression 10%
```

**Question answered: does the file need unwrapping?** It does not. The Inspector accepts the CLI's `{ "result": … }` envelope as well as the bare summary that mcpdo and a piped run print.

**Caution: save only completed runs.** The baseline is read before anything connects. A file that is not a summary, or one from a run that stopped early, exits `1` with `load_baseline_invalid`.